# Decision guide: getting speech, images, and files to Claude in Claude Desktop

Each option below was added in Claude Desktop v1.25927.0 on 2026-08-04. Choose by the kind of input you have.

**You want to speak instead of type.** Click the microphone in the composer, the box where messages are written. The release made that click start dictation immediately. To move between dictation and voice mode, use the chevron that was added next to the microphone button. The app remembers the choice.

**You want to point at something on a web page during a Code session.** Use capture and annotation in the Browser pane. You can capture the page on display, mark it up, and attach the image to chat. The feature covered external sites as well.

**You want Claude to change an image file.** Paste or attach it in Cowork. The release put pasted and attached images into the session's uploads folder, which let Claude open the actual file and edit it.

**Your files are on a Windows mapped network drive.** In third-party (3P) deployments, the release added support for mounting mapped network drives into the Cowork sandbox. Shell commands and document processing could then work with files on those drives. It also fixed a bug in which a mapped network-drive folder added mid-session was rejected with a message to use the folder picker.

| Input | Where | Feature |
|---|---|---|
| Speech | Composer | Microphone and chevron |
| A web page view | Code | Browser pane capture and annotation |
| An image to edit | Cowork | Uploads folder |
| Network-drive files | Cowork, 3P, Windows | Mapped drive mounting |